# How to turn on automatic deletion of inactive Claude Tag sessions

Claude Tag records the work Claude does in a Slack thread, channel, or direct message as a session. On the Enterprise plan, the **Retention period for Claude Tag sessions** setting deletes those sessions after a chosen number of days without activity, anywhere from 30 to 36,500.

**Before you start.** You need to be an Owner, or hold a custom role that sets **Privacy** to **Can manage**. A role with **Privacy** at **Can view** shows the saved period but can't change it.

**Know what you're committing to.** The period reaches sessions that are already past it, so old sessions are eligible as soon as you save. No channel or person can be exempted. A deleted session can't be recovered, and nobody is notified.

**Steps**

1. Open **Organization settings > Data and privacy** (https://claude.ai/admin-settings/data-privacy-controls).
2. In the **Data retention** section, find the **Retention period for Claude Tag sessions** row.
3. Select **Days** in the row's unit menu and enter the number of days.
4. Click **Apply changes**.
5. Click **Confirm changes**.

To adjust the period later, enter a new number of days in the same row. To end automatic deletion, select **Off** in the unit menu. Both edits also need **Apply changes** followed by **Confirm changes**.

**What happens next.** Deleting can begin within an hour of saving and can take up to 30 additional days. Switching Claude Tag off does not halt it.